**Git workflows in Claude Code**

Git workflow support in Claude Code, Anthropic's AI coding agent, covers the full flow around a change: commits with conventional messages, branches, and pull requests (PRs) with proper summaries. A single request can combine the code fix and all of the git steps, for example:

```
fix the off-by-one, commit with a conventional commit message, and open a PR.
```

Claude works through the fix, the commit and the pull request from that one prompt, so you can hand these steps off instead of switching to your git client.